**What's already checked by default under Access on the Microsoft 365 card?**

On the Config page in Claude for Government, the **Access** setting for the Claude Desktop Microsoft 365 connector starts with eight Default Microsoft Graph permissions pre-selected:

- `Mail.Read`
- `Mail.Read.Shared`
- `Calendars.Read`
- `Calendars.Read.Shared`
- `Files.Read.All`
- `Sites.Read.All`
- `Chat.Read`
- `OnlineMeetings.Read`

Pre-selection on the Config page doesn't approve them in Microsoft Entra. Every permission you keep selected also has to be added as a delegated permission under **API permissions** on the app registration and approved with admin consent, along with `User.Read` and `offline_access`.